After months of calling an internal lighting-cue server through direct API requests, a theater's developer is rebuilding the assistant as an agent in the Claude Console. His old requests all carried `mcp-client-2026-09-15`, and he is unsure whether that value belongs to the private connection or to the API he was calling.

The connection is an MCP tunnel on Claude Platform, a research preview that links a workspace to private Model Context Protocol (MCP) servers. Its required beta headers, `mcp-client-2026-11-21`, `mcp-client-2026-09-15` or `mcp-client-2025-11-20`, are listed for the Messages API alone. No header is listed for Claude Managed Agents under the tunnel requirements, although Managed Agents supports tunnels on all models. In the Console he creates a session, chooses **Create new agent**, opens the **MCP server** dropdown, selects the tunnel, and enters its **Subdomain** and **Path**. Any Messages API calls he keeps still need one of the three headers.